**Worked example: porting a Claude API handler from Java to PHP**

A team is moving a Claude API integration from the Java SDK to the PHP SDK. The Java handler catches `NotFoundException`, then `RateLimitException`, then the base class `AnthropicServiceException`, all from `com.anthropic.errors`.

Most class names survive the move. `BadRequestException` (400), `PermissionDeniedException` (403), `NotFoundException` (404), `UnprocessableEntityException` (422), `RateLimitException` (429) and `InternalServerException` (500 and above) are spelled identically in both SDKs. Three rows need translation:

| Condition | Java | PHP |
|---|---|---|
| 401 | `UnauthorizedException` | `AuthenticationException` |
| Network failure | `AnthropicIoException` | `APIConnectionException` |
| Base class | `AnthropicServiceException` | `APIStatusException` / `APIException` |

PHP places these classes in the namespace `Anthropic\Core\Exceptions`, so the full name of the 429 class is `Anthropic\Core\Exceptions\RateLimitException`. The ported chain keeps the Java order and closes with the status base class, `APIStatusException`:

```php
use Anthropic\Core\Exceptions\NotFoundException;
use Anthropic\Core\Exceptions\RateLimitException;
use Anthropic\Core\Exceptions\APIStatusException;

try {
    // Claude API call
} catch (NotFoundException $e) {
    // 404
} catch (RateLimitException $e) {
    // 429: back off and retry
} catch (APIStatusException $e) {
    // any other error status
}
```

Had the target been the Ruby SDK, the chain would rescue `Anthropic::Errors::NotFoundError`, `Anthropic::Errors::RateLimitError` and `Anthropic::Errors::APIStatusError` in that order, again with the dedicated errors namespace and not a bare name like `Anthropic::RateLimitError`.